**When an organization's effort level overrides your Claude Code settings**

The effort level written in your user, project or local Claude Code settings can be overridden by a level that your organization chose. This affects only the organization default model, and other models are left out of the override. It happens when an Owner has set a default effort level and has enabled a particular option at claude.ai/admin-settings/models, named **Always start with the default model and effort level**.